The frontmatter `name` field of a personal skill (under `~/.claude/skills/`) or a project skill (under `.claude/skills/`) sets the command that Claude Code shows in the `/` menu and that you type, unless another command already uses that name. Take `.claude/skills/deploy-staging/SKILL.md`: without the field, its command is `/deploy-staging`. Adding this line makes it `/deploy`:

```yaml
name: deploy
```

The directory name also invokes the skill, so `/deploy-staging` still works after `name` is set.